One workspace, once given an encryption key from your key management service, keeps that key for good on Claude Platform. For that reason, adopting a different key calls for a second workspace created with it, followed by a shift of traffic away from the first. The key in question is the customer-managed key (CMEK). Attach the new CMEK before the new workspace serves traffic, since a key can take up to a day to take effect on a workspace that already does.